**Architecture memo: network paths and permissions of a running MCP tunnel**

To: the platform team that administers our Kubernetes cluster
About: an MCP tunnel on Claude Platform (research preview), installed with the Anthropic Helm chart using programmatic access, meaning that the chart's setup component provisions credentials through Workload Identity Federation

**Inbound.** The chart's NetworkPolicy denies ingress to the proxy pod out of the box, because `networkPolicy.ingress.enabled` defaults to `true`. We have nothing to switch on.

**Outbound to MCP servers.** Restricting pod egress is an additional step. We set `networkPolicy.egress.enabled: true` and populate `networkPolicy.egress.mcpServers` with entries that cover every upstream MCP server. Entries can be pod label selectors or CIDR ranges.

**Outbound to the tunnel edge.** The cloudflared container's traffic to the tunnel edge does not belong in the `mcpServers` list. It is allowed through its own key, `networkPolicy.egress.cloudflaredEgressCIDRs`.

**The daily job.** You will see a CronJob whose name is the Helm `fullname` followed by `-cert-renew`. The chart deploys it only with programmatic access. It runs `setup renew-cert` on the schedule in `serverCert.cronSchedule`, which is `0 0 * * *` UTC unless we override it. Most runs change nothing: the job is a no-op until the server certificate is within `serverCert.renewBefore` of expiring, and that window defaults to 30 days.

**What the job touches.** Renewal happens inside the cluster. The job takes the certificate authority (CA) already stored in the Secret, signs a fresh server certificate with it, and makes no API calls. Its only requirement is the Kubernetes RBAC that the chart itself grants.